Two colleagues each added an automatic tweak to the shell commands Claude Code runs. One appends a dry-run flag, and the other swaps in a wrapper script. They never see both changes together, and they can't predict which one will apply.

Both tweaks are `PreToolUse` hooks that return `updatedInput`, the field that rewrites a tool's input before it runs. When multiple `PreToolUse` hooks return `updatedInput`, Claude Code doesn't merge the rewrites, and it doesn't guarantee which rewrite the tool runs with.

The rule to follow is that no more than one hook should rewrite the same tool's input. The colleagues can fold both changes into a single `PreToolUse` hook that adds the flag, applies the wrapper and returns one `updatedInput`, then remove the other hook's rewrite.